Rotating or moving one file would silently lift every stop in the openshell-policy reference for Claude Managed Agents. When that file is absent, the system concludes "nothing is stopped", exactly as it would on a new host. Two safeguards help keep stops in the right place: no `agentpolicy` command runs without a config file (defaults would write to a file no dispatcher reads), and `stop`, `resume` and `status` print the path in use. A dedicated stop store that fails closed after it has once existed is the real fix, still an open point in the architecture document. The file in question is the ledger.